Sometimes Anouk's migration script dies with an exception halfway through, leaving edited files behind and never reaching her undo code. She uses file checkpointing in the TypeScript Claude Agent SDK, where a single-shot `query()` throws after yielding an error result. Wrapping the `for await` loop in try/catch lets the script carry on:

```typescript
const response = query({
  prompt: "Refactor the authentication module",
  options: {
    enableFileCheckpointing: true,
    permissionMode: "acceptEdits" as const,
    extraArgs: { "replay-user-messages": null }
  }
});

let checkpointId: string | undefined;
let sessionId: string | undefined;

try {
  for await (const message of response) {
    if (message.type === "user" && message.uuid && !checkpointId) {
      checkpointId = message.uuid;
    }
    if ("session_id" in message) {
      sessionId = message.session_id;
    }
  }
} catch (error) {
  console.error(`Session ended with an error: ${error}`);
}
```

When the failure was an error result, the loop has already captured the checkpoint ID (the user message UUID to restore to) and the session ID needed for resuming. Connection or process failures yield no result message, so she guards the rewind with `if (checkpointId && sessionId)`.